**`access_type` and the linked organization: profile fixes for `linked_billing_required`**

`access_type` is a field on a user profile, the record that a Claude organization links to in Claude Platform OAuth linked billing (beta). For an organization limited to billing customers, a value other than `passthrough` causes `403 linked_billing_required`. Update the profile, and allow about 10 minutes for the change:

```json
"access_type": "passthrough"
```

The profile's link can cause the same error. A profile linked to the organization that owns your app works only while the app's status is **Testing**, so bill a customer's profile instead.